**What do I pass to `ant beta:sessions connect`, and where do I find it?**

*New to Claude Managed Agents here. I want to attach my terminal to an agent run with the ant CLI, but I don't know what argument the command wants.*

It takes the ID of a session that lives in your workspace. With ant CLI 1.32.0 or later, the call looks like this:

```bash
ant beta:sessions connect sesn_011CZkZAtmR3yMPDzynEDxu7
```

There are three places to copy the session ID from:

- The response you got back when you created the session.
- The output of `ant beta:sessions list`.
- The Claude Console.

If you didn't keep the create response, running `ant beta:sessions list` gets you the ID without leaving the terminal.